`/v1/sessions/{session_id}/threads` is where session threads live in the Claude Managed Agents beta. A session thread is the event stream of one subagent in a multiagent session, so it is the tool for following what a particular subagent does. In Python and TypeScript the matching SDK methods sit under `client.beta.sessions.threads`, and in Go under `client.Beta.Sessions.Threads`.